# Onboarding memo: what our strict tools do when a call goes wrong

Welcome to the agent team. Our service calls the Claude API with `claude-opus-5-6`, and our tool definitions set `strict: true`. That flag guarantees that a call's `input` follows the tool's `input_schema` and that its `name` is valid, provided the stop reason is `tool_use`. This memo covers mismatches, meaning calls that break their schema or name a client tool that the request doesn't include.

**Expect silence first.** On models later than Claude 5.5, which includes ours, a mismatch can leave the response with fewer tool calls than we anticipated. The API raises no error, so our code can't assume a particular number of calls. Claude 5.5 and earlier models have separate structured outputs guidance.

**Throw away failed responses.** Rarely, the response stops with `schema_enforcement_failed`. Drop all of it. None of its tool calls may be run, however correct they look.

**Watch the rest of the request.** A mismatch can affect things that seem unrelated:

- Thinking that never appears in the response can still be counted toward the output token limit.
- The response might contain no further thinking blocks.
- Compaction at a token threshold might not run again before our next request.
- Tool result clearing might also wait until the next request.

**Know the server tool rule.** When a server tool is strict, it runs only for a call that matches. Code execution is the exception, so don't rely on that rule for it.